**Handling a content scan that remains `processing`**

A `processing` result in the Plugins API means that a plugin version's content scan has not delivered an outcome yet. You set the time limit for waiting yourself; 15 minutes is one example. On reaching it, leave the files alone and look at the scan again later. Uploading the same files a second time is the wrong response. Contact support if the scan is still `processing` after your limit has passed several times.